`/v1/messages`, when used with the `web_fetch` tool, is the endpoint to which the web fetch tool's data handling terms apply on Claude Platform. Under those terms, the tool is eligible for zero data retention (restrictions apply to Covered Models) and is not HIPAA eligible. A Messages API request uses web fetch by including an entry like this one in `tools`:

```json
{"type": "web_fetch_20250910", "name": "web_fetch"}
```